Attachments, files generated by tools, artifacts and message content all go away together with a chat when its user deletes it in claude.ai, apart from the exceptions documented as content that remains after a delete. For a Claude Enterprise export built on the Compliance API, such a chat can arrive among changed chats yet offer nothing to download. The export should log a deletion instead of an update. The way to recognize the case is that the chat's `deleted_at` field has a value.